Omar joined a team where people summon the pull request agent with different words, and he is building a cheat sheet. His own first attempt was buried at the end of a long paragraph, which is the wrong place for it.

PR Steward, the agent that works on GitHub pull requests, takes start and stop commands at the start of a top-level comment on an open pull request:

| Comment | Effect |
| :- | :- |
| `@claude steward` | Starts PR Steward |
| `@claude steward stop` or `@claude unwatch` | Stops PR Steward |
| `@claude babysit`, `@claude watch` | Other spellings of the start command |
| `@claude babysit stop`, `@claude watch stop` | Other spellings of the stop command |

`@claude stop` also stops PR Steward, and it has to be the whole comment. Omar needs write access to the repository to start or stop PR Steward with any of these comments.